Photo Restoration is a plugin listed in the Claude marketplace. It works on old or damaged photos kept in a user's MegaScenes library and restores them. The listing names five kinds of damage that the plugin repairs: scratches, tears, creases, stains and faded colors. It also describes the outcome as "the same photo with the same people."